**Q: Is there a better way to find what's breaking my Claude prompt cache than diffing two giant request bodies by hand?**

Use cache diagnostics on Claude Platform. It shows where a request's prefix diverged from the cached one. That location is what you need, because the cache is a byte-exact match over tools, then system prompt, then messages, and everything after the first difference is written again instead of read.

The signal to reach for it is a drop in cache reads. After any cache-invalidating change, such as a new `effort` value or an edited tool definition, confirm that cache reads have not dropped. If they have, cache diagnostics points to the place where the prefix stopped matching.